A garage's diagnostic assistant walks mechanics through long fault-finding chats on Claude Opus 5.6. Its developer adds the sentence "The van is a diesel" to the system prompt once the mechanic mentions it, and the whole chat is then processed from scratch.

The cause is how prompt caching in the Messages API works. It hashes the request prefix in a fixed order: `tools` first, `system` second, `messages` last. The top-level `system` field therefore sits close to the start. Any edit there, even one appended sentence, yields a different hash, and the cache misses for the system prompt and for each cached message that follows.

Leave `system` as it was and append a mid-conversation system message to `messages`:

```json
{"role": "system", "content": "The van is a diesel."}
```

Claude Opus 5.6 supports this. On a model that doesn't, migrate to a supported one or use the top-level `system` field.